Understand is the second step of the default workflow in `/pdf-viewer:annotate`, a command of Anthropic's PDF Viewer plugin. It comes after the PDF is opened and before any annotations are proposed. Claude is instructed to read the document's content by calling the `interact` tool with `get_text` on the first page range, and that range is limited to 20 pages or fewer.